`projectIdentifier` is the parameter through which an AWS SDK passes an end customer's Amazon Bedrock project ID on an Enterprise Frontier Safeguards (EFS) request to Claude. The project is the isolated Bedrock project that a platform creates for each end customer who uses EFS. One restriction comes with naming it: such a request can't use an application inference profile.